**Noticing changes to the set of organizations**

The organizations covered by a Compliance Access Key can change, and the Claude Compliance API offers two ways to follow this. For events, query the Activity Feed for the types `org_parent_join_proposal_created`, `org_join_proposal_decided`, `org_deletion_requested`, and `org_deleted_via_bulk`. For the current set, repeat a full listing on a schedule, reading all pages by way of `next_page` every time. That listing is the List organizations endpoint at `/v1/compliance/organizations`.